A marketing head keeps a list of projects that get postponed every quarter. A regular sweep of competitors has been on it for two years. It matters, but something more urgent always wins, and she wonders whether it belongs in an AI pilot at all.

Anthropic's deployment guide suggests it does. The guide says functional leads tend to see the biggest return from Claude Cowork, its desktop product for agentic knowledge work, in "not doing the same work faster, but doing the work that mattered but was never a P0," meaning work that nobody had time to do.

The quarterly competitive sweep that marketing always meant to run is one of its three examples. The others are regulatory monitoring across forty jurisdictions that a legal team could not staff, and per-account dashboards that sales managers wanted but could not get engineering cycles for.